`/claude-api latency-optimize` can be followed by a path, a change to try, a target or a question. The claude-api skill's latency workflow takes that text as the request, starts from it and does not ask the user to repeat it. A latency request phrased in plain words, without the subcommand, gets the same reading when it leads to this workflow. If the request leaves a point open, the workflow does the sensible thing, tells the user what it assumed and carries on.